**Q: I assumed any organization with an Anthropic API key could manage RBAC group membership through the Claude API. We aren't on Enterprise. Can we still remove users from groups this way?**

No, that assumption is wrong. The RBAC Groups API is limited to Claude Enterprise organizations, and that limit covers the Remove RBAC Group Member endpoint, `DELETE /v1/organizations/rbac_groups/{rbac_group_id}/members/{user_id}`. An organization outside Claude Enterprise doesn't have access to it.

Claude Enterprise organizations face one further restriction: the endpoint can't remove users from groups provisioned by an identity provider (source type `"scim"`), since the API can't modify the membership of those groups.